List or object? That is the first check for code that handles the outcome of a search by the Claude Messages API's web search tool. An object signals failure: its `type` is `web_search_tool_result_error`, and `error_code` gives the reason. A list signals success, whether it is filled with `web_search_result` entries or empty because no page matched. The value under test is the `content` field of the `web_search_tool_result` block. A successful search with zero matches looks like this:

```json
{
  "type": "web_search_tool_result",
  "tool_use_id": "srvtoolu_01WYG3ziw53XMcoyKL4XcZmE",
  "content": []
}
```